# Handover note: what the session may not count and the trace will not show

Dear Amara,

You are taking over our travel-itinerary agent, which is built on the Claude Managed Agents beta (header `managed-agents-2026-04-01`) with async tools. Two platform rules surprised me, and both concern things that seem as though they should be present but may not be.

The first involves links. Our custom hotel-lookup tool returns each hotel's web address, and the agent sometimes needs to read that page. Web fetch works alongside async tools. However, an address that reaches the agent through a custom tool's result is not certain to be treated as a URL that appeared in the session. Please don't build a flow that depends on it being treated that way.

When a fetch is really required, the route is through us. Look at the URL first and confirm that it is one you expect. Only after that check should it go to the session, in a `user.message` event. Keep that order if you automate the step: forwarding every address that a tool returns would skip the check.

The second rule involves tracing. OpenTelemetry spans, the timed records that make up a trace, are supported with async tools, but two things are left without one. A script has no span, and a call that has no event has no span. I once lost an afternoon hunting for a script in a trace before I learned this. If a span is missing, ask whether you are looking for a script or for a call without an event before you suspect our collector.

Best,
Jonas